**Who decides what a hold covers when I use the litigation-legal plugin's `legal-hold` skill? I've seen holds go wrong in both directions.**

You decide. The `legal-hold` skill, part of the litigation-legal plugin in Anthropic's claude-for-legal repository, does not make scope calls alone. It proposes a scope from the matter context, and the user confirms it.

The skill gives a reason for each direction of error. A scope that is too broad creates operational burden. A scope that is too narrow creates spoliation risk, meaning exposure from relevant material being deleted or destroyed when it should have been preserved. The skill leaves that trade-off to the user's judgment, so its proposal is a starting point for you to accept or change.